A nonprofit's astronomy Q&A bot is being tested for a cheaper Claude API configuration, and the volunteer developer must tell the treasurer which part of the testing bill is predictable.

The search is a staircase walk over model tiers and effort levels, entered at the highest cost-plausible new-generation tier at low effort. The first probe is budget-bounded, because it is the top tier's cheapest cell.

What follows a fail is less predictable. The walk normally prunes against the incumbent, the passing cell whose cost later candidates must be projected to beat. Before the first pass there is no incumbent, so stepping right along the top row to higher effort is cost-unbounded by construction. That spending is the price of learning whether the top tier can meet the quality floor at all. Once an incumbent exists, rightward steps are capped at one or two notches.